`OfAdaptive` and `anthropic.ThinkingConfigParamOfEnabled(N)` split the work of enabling thinking (Claude's internal reasoning) by model generation in the Anthropic Go SDK. The `OfAdaptive` variant is for Fable / Mythos 5/5.1/5.2, Opus 4.6+ and Sonnet 4.6+, and it lets Claude decide when and how much to think. The helper function is for older Claude API models; its budget `N` must be 1024 or more and smaller than `MaxTokens`.

```go
// Fable / Mythos 5/5.1/5.2, Opus 4.6+, Sonnet 4.6+
adaptive := anthropic.ThinkingConfigAdaptiveParam{Display: anthropic.ThinkingConfigAdaptiveDisplaySummarized}
thinking := anthropic.ThinkingConfigParamUnion{OfAdaptive: &adaptive}
```